**The last option in the effort list**

Chloe leads a migration of a large billing service and wants to launch Claude Code at a very high effort level. Among the `--effort` options she sees `low`, `medium`, `high`, `xhigh`, `max`, and one more name that she cannot place on the scale.

That option is `ultracode`, and it does two things at once. It requests `xhigh` effort, and it turns ultracode on:

```bash
claude --effort ultracode
```

The effort level requested is therefore `xhigh`, not `max`. This value requires Claude Code v2.1.203 or later, so Chloe runs `claude update` on an older workstation before trying it. Available effort levels depend on the model. Like other `--effort` values, it applies to the current session and does not persist, so she passes it again for each migration session.